**`CLAUDE.md` for repository conventions in Claude Tag**

A `CLAUDE.md` file at the repository root tells Claude Tag, which works on GitHub repositories from Slack, which conventions to follow. Typical contents include file layout, pull request labels, and dependencies to install. The file guides Claude but doesn't gate anything. When a pull request absolutely must carry a label or pass a check, enforce that with a repository rule instead of relying on `CLAUDE.md`.